Henrik, a Kotlin developer, tuned his wheel speed for Claude Code in a standalone terminal and was pleased with it. Inside his JetBrains IDE's terminal he changes the number several times and the scrolling stays the same.

He has not mistyped anything. With fullscreen rendering, the research-preview mode in which Claude Code scrolls the conversation itself, the `CLAUDE_CODE_SCROLL_SPEED` environment variable normally multiplies the base scroll distance:

```bash
export CLAUDE_CODE_SCROLL_SPEED=3
```

In the JetBrains IDE terminal, however, Claude Code ignores that variable and applies its own scroll handling. The reason is that this terminal sends scroll events at a much higher rate than other emulators, so a multiplier tuned elsewhere overshoots there. The `/scroll-speed` command, which adjusts the same value interactively, isn't available in the JetBrains IDE terminal either. Henrik can keep the variable for his standalone terminal.